A district technology specialist, Rosalind Achebe, wants to install a math quiz-building tool for teachers, but some of them may lack access to the standards database it draws on. She needs to know which instructions apply to whom.

The k12-check-for-understanding skill, in the GitHub repository anthropics/k12-teacher-skills, builds 1–3 item formative checks for a math standard. Its file `plugin/skills/k12-check-for-understanding/references/learning-commons-kg.md` sets out the call sequences for the Learning Commons Knowledge Graph that the skill's Step 2 uses. That file applies only when the Knowledge Graph connector is available. Without the connector, the skill follows the not-connected branch in its SKILL.md instead. Rosalind therefore has two documents to read: the reference file for teachers with the connector, and SKILL.md for those without it.